**Q: What type do I wrap GitHub repo params in to put several of them in a Java `List` for a Managed Agents session?**

Wrap each one in `SessionCreateParams.Resource.ofGitHubRepository(...)`. In the Anthropic Java SDK's beta Claude Managed Agents API, a repository mounted into a session is a session resource, described by `BetaManagedAgentsGitHubRepositoryResourceParams`. Build the params for each repository, pass them through that factory method, and gather the results with `List.of(...)`:

```java
import java.util.List;

var resources = List.of(
    SessionCreateParams.Resource.ofGitHubRepository(BetaManagedAgentsGitHubRepositoryResourceParams.builder()
        .url("https://github.com/org/frontend")
        .mountPath("/workspace/frontend")
        .authorizationToken("ghp_your_github_token")
        .build()),
    SessionCreateParams.Resource.ofGitHubRepository(BetaManagedAgentsGitHubRepositoryResourceParams.builder()
        .url("https://github.com/org/backend")
        .mountPath("/workspace/backend")
        .authorizationToken("ghp_your_github_token")
        .build()));
```

Every entry states its own URL, mount path and token, and the list describes multiple repositories for the same session.